**Four request options with full eligibility**

`inference_geo`, `effort`, `speed: "fast"` and `role: "system"` messages can all be used on Claude's `/v1/messages` endpoint under HIPAA readiness, Legacy zero data retention (ZDR) or Enterprise Frontier Safeguards ZDR (beta).

- `inference_geo` is the data residency option.
- `effort` is the effort option.
- `speed: "fast"` selects fast mode, which gives faster inference on the same endpoint; ZDR applies regardless of speed setting.
- `role: "system"` adds mid-conversation system messages, which take the standard inference path with nothing stored server-side after the response.